An author who prefers not to give an Agent Skill an -ing name like `analyzing-spreadsheets` has two other accepted styles. The same Skill could be called `spreadsheet-analysis`, which is a noun phrase, or `analyze-spreadsheets`, which is an action-oriented name. For a PDF Skill the matching pair is `pdf-processing` and `process-pdfs`. The -ing pattern, known as gerund form, is the suggested one, while noun phrases and action-oriented names count as acceptable alternatives to it.